Late in the day, Fatima, who builds internal tools for a bakery chain, faces a list of design questions from her coding assistant and has no strong opinion on them. She is tempted to hand the decision back. The `/feature-dev` command in the Feature Development Plugin (anthropics/claude-plugins-official) anticipates that reply in Phase 3, Clarifying Questions, the phase meant to resolve all ambiguities before designing.

If the user says "whatever you think is best", the command tells Claude to provide its recommendation and get explicit confirmation. The phrase alone therefore does not settle the question. Under the command's instructions, Fatima would be shown a recommended answer and asked to confirm it explicitly.